**`runner.compactBeforeNextTurn()` beside the threshold-based edit**

`runner.compactBeforeNextTurn()` lets TypeScript code decide when a Claude tool runner's conversation gets compacted, that is, summarized. The Ruby SDK offers the same control as `compact_before_next_turn` on the runner. The alternative in both SDKs for API version `2026-10-21` is automatic: a `compact_20260112` edit, sent with the `compact-2026-01-12` beta, compacts at a token threshold of 50,000 or higher.

```typescript
runner.compactBeforeNextTurn();
```